# Worked example: interrupting one of three subagent copies

This example follows a multiagent session in Claude Managed Agents (beta, header `managed-agents-2026-04-01`). Each agent works in a session thread, and the session-level event stream serves as the primary thread.

**Setup.** The primary thread's agent calls three copies of one subagent. That creates three child threads, A, B and C, all associated with the same `agent`.

**What the client sees.** It reads `/v1/sessions/{session_id}/events/stream`. This condensed view marks the start of each copy's work without relaying all of its activity. Blocking events do come through, so a tool permission request from B appears there. B is now blocked on `requires_action`.

**The interrupt.** The operator decides that B's task is unnecessary. With `thread` holding B, the Python SDK call is:

```python
client.beta.sessions.events.send(
    session.id,
    events=[{"type": "user.interrupt", "session_thread_id": thread.id}],
)
```

**The effect on B.** Its pending tool call is closed with an error tool result: "Tool execution was interrupted before completion. Please retry." Had several calls been pending, each would be closed the same way. Next, `session.thread_status_idle` is re-emitted with `stop_reason: end_turn`. The model isn't sampled in between.

**The effect on the primary agent.** B never delivers the end-of-turn report that a child usually sends. While the primary agent waits on B, it starts no turn on its own. Here, A finishes later, and A's report is the input that lets the primary agent begin a new turn. If neither A nor C had a report still to send, the operator would send a `user.message` to get it moving.